**What do mean, ci_lo and ci_hi mean in a hillclimb PairedDelta?**

In the hillclimb state schema (v2), the format of the `state.json` file that feeds the eval report `report.html`, a `PairedDelta` compares a variant with a reference, case by case. Its shape is:

```ts
{
  mean:  number,
  ci_lo: number, ci_hi: number,
  n:     number,
  significant: boolean,
}
```

`mean` is the average of the per-case differences, where each difference is `variant_mean - ref_mean`. A positive value means the variant's scores were higher on average than the reference's. `ci_lo` and `ci_hi` are the lower and upper bounds of a Wald confidence interval taken over those per-case deltas. The object lives under a variant's `paired` field, keyed by split and then by metric id, and is measured against the baseline.